**I just started at a clinic and someone told me to try the CMS Coverage connector in Claude. What kinds of services do these policies even apply to?**

They are Medicare Part B coverage policies, and they settle two things: whether Medicare will pay for something, and under what circumstances. Across the United States, they apply to medical services, procedures, durable medical equipment (DME, such as wheelchairs or oxygen systems), laboratory tests, and injectable drugs that are administered in medical settings.

With the connector, you can ask Claude to search for these policies, retrieve them, and monitor them for changes. Keep the boundary in mind as you learn: Part D prescription drug formularies and Part A inpatient hospital coverage are not available through this connector.